A data team's agent cleans up spreadsheets over long conversations, and its fast model asks a stronger model for guidance many times. Each time, the stronger model reads a transcript that largely repeats the previous one. The team uses the advisor tool in the Claude Messages API (beta header `advisor-tool-2026-03-01`), where the executor model consults an advisor model, and the relevant setting is the tool's `caching` parameter. It turns on prompt caching for the advisor's own transcript across calls within a conversation.

```json
{
  "type": "advisor_20260301",
  "name": "advisor",
  "model": "claude-opus-5-6",
  "caching": {"type": "ephemeral", "ttl": "5m"}
}
```

The value is an object or null. Its default is `null`, which means off, so the team has to add it deliberately. The object's `type` is `"ephemeral"`, and `ttl` is either `"5m"` or `"1h"`.